A founder with an agent on Claude Managed Agents may need graphical output, a viewer for results built over the Files/Sessions API, or some way of interacting with the agent. The `launch-your-agent` skill for Claude Code never puts any of these into v0, the agent's first version, by default. It offers whichever one fits as a standard tailored extension. The project's CLAUDE.md, in the anthropics/launch-your-agent repository, groups these options under the name "generated interface".